**The TTS and lipsync pipeline QuickDesign warns against**

The QuickDesign skill's voice-continuity reference describes a typical wrong pipeline. Segment 1 is generated natively with Seedance 2.0 R2V (reference-to-video), which is correct. The run then extracts the audio, clones the voice, produces text-to-speech (TTS) audio for segments 2 and 3, generates two silent Seedance R2V clips, lipsyncs both and concatenates everything. According to the reference, the result drifts in length, coming out at 35s instead of the 45s target, because lipsync's `sync_mode=cut_off` truncates the silent video to the length of the TTS audio.